When updates contain too much of one thing or too little of another, say so in a message. A person tired of newsletters can ask to have them left out and to hear only about email that needs a reply. Someone who cares about schedules can ask to be told every time a date changes, along with what else the change affects. Claude Duet, the proactive agent in research preview, accepts this kind of instruction about both the topics and the frequency of its messages.